`{id: "claude-opus-5-5", speed: "fast"}` is the Managed Agents (beta) `model` config that puts Claude Opus 5.5 in fast mode. It works on two platforms: the Claude API and Claude Models on Google Cloud (Anthropic managed). Claude Opus 5 also accepts `speed: "fast"` in Managed Agents, but on the Claude API only. These rules describe Managed Agents; fast mode for Messages API requests and for other platforms is documented separately.

```python
# Python: `model` on client.beta.agents.create
model = {"id": "claude-opus-5-5", "speed": "fast"}
```